A manager at a verified organization asks what a log-analysis agent will cost per token after it moves from Claude Mythos 5 to Claude Mythos 5.2. The developer's spreadsheet still holds the old rates.

Three cells change, all in USD per million tokens. Input falls from $10 on Claude Mythos 5 to $8 on Claude Mythos 5.2. Output falls from $50 to $40. Prompt cache reads fall from $1 to $0.20, so 50 million cache-read tokens cost $10 instead of $50. Cache read prices differ by model, which means each model needs its own cell.

The spreadsheet gives only an estimate, and cost should be re-baselined after the migration. Claude Mythos 5.2 is limited to organizations verified through Anthropic's verification programs, so access needs confirming before the switch to `claude-mythos-5-2`.